**`PluginReach` and `PluginShareTarget` (Claude API)**

`PluginReach` and `PluginShareTarget` are types in the organization Plugins resource of the Claude API, each with three alternatives. `PluginReach` is a string that takes the value `"contained"`, `"privileged"` or `"remote"`. `PluginShareTarget` is a union whose members are `PluginTargetOrganization`, `PluginTargetRBACGroup` and `PluginTargetOrganizationMember`.

```
PluginReach = "contained" or "privileged" or "remote"
PluginShareTarget = PluginTargetOrganization or PluginTargetRBACGroup or PluginTargetOrganizationMember
```